Porting a customer portal to Claude Platform on AWS, Rafael hits an exception on a line that merely reads a property. No request has been made yet, and he assumes that he broke an import.

The behavior is intended. Version 0.9.0 (2026-10-20) of the AWS SDK package in Anthropic's TypeScript SDK repository (anthropic-sdk-typescript) began throwing an `AnthropicError` when `actionURLs` is read on `userProfiles` or `beta.userProfiles`, because the AWS gateway doesn't serve it. With `client` as his AWS client, both of these reads throw:

```ts
client.userProfiles.actionURLs;      // throws AnthropicError
client.beta.userProfiles.actionURLs; // throws AnthropicError
```

Switching between the two namespaces won't help. Rafael should remove the `actionURLs` access from any code path that uses the AWS client.